Text for Claude is written in Ruby as a hash with two keys, `role` and `content`, and that hash is placed inside an array even when there is only one. A greeting from the user looks like this:

```ruby
[{role: "user", content: "Hello, Claude"}]
```

In the Anthropic SDK for Ruby, an array of this shape is the value of the `messages` keyword argument, which is passed to the client's `messages.create` method alongside `max_tokens` and `model`.